# How to put readable names on GitHub activities from the Compliance API

IDs are hard to read in a report. Several GitHub-related activities from `GET /v1/compliance/activities` carry names, but each name field has its own meaning and all are optional.

1. **Label a new GitHub Enterprise (GHE) configuration.** A `ghe_configuration_created` activity (`GheConfigurationCreated`) means that an admin created one. Show `display_name`, the name it was given, beside `hostname`, the hostname of the GitHub Enterprise instance. Add `port` when it has a value, as it holds a custom port that is not the HTTPS default.

2. **Label an edit by its hostname.** On `ghe_configuration_updated`, `display_name` is the new name and is recorded only when the name changed. `hostname` is included for context and is immutable, so it identifies the instance and should never be presented as a changed setting.

3. **Label a removal by its final name.** A `ghe_configuration_deleted` activity (`GheConfigurationDeleted`) means that an admin deleted the configuration. Its `display_name` is the name in effect at deletion, and `hostname` and `port` may be present too.

4. **Label GitHub integration events.** On `claude_github_integration_created` and `claude_github_integration_deleted`, `organization_name` names the GitHub organization and `repository_name` names the GitHub repository that the integration is or was connected to. Each is supplied only when known.

5. **Fall back to the ID.** This Python function handles missing names for those five types:

```python
def label(activity):
    if "integration_id" in activity:
        names = [activity.get("organization_name"), activity.get("repository_name")]
        fallback = activity["integration_id"]
    else:
        names = [activity.get("display_name"), activity.get("hostname")]
        fallback = activity["ghe_configuration_id"]
    return " / ".join(n for n in names if n) or fallback
```